Game studio build engineer Oskar has his GitLab job writing a Google credential file to `/tmp/cred.json`. He isn't sure which step connects that file to Claude, and he also wants Google's command-line tool signed in during the same job.

For Claude Code in GitLab CI/CD (a beta integration maintained by GitLab) on Google Cloud's Agent Platform, the link is an environment variable. Pointing `GOOGLE_APPLICATION_CREDENTIALS` at the Workload Identity Federation credential configuration makes it available to Claude Code through Application Default Credentials. The example job then reuses that file for the gcloud CLI and selects the project:

```yaml
before_script:
  - export GOOGLE_APPLICATION_CREDENTIALS=/tmp/cred.json
  - gcloud auth login --cred-file=/tmp/cred.json
  - gcloud config set project "$GCP_PROJECT_ID"
```

Oskar places these lines after the step that creates the file. The export serves Claude Code, the login serves gcloud, and `GCP_PROJECT_ID` is his Google Cloud project ID, stored as a CI/CD variable.